**With synchronous plugin install on, my `claude -p` job can sit waiting on marketplaces. Is there a default timeout, or can I set one?**

No timeout applies by default: when `CLAUDE_CODE_SYNC_PLUGIN_INSTALL_TIMEOUT_MS` is unset, Claude Code waits until the stage of synchronous plugin installation that includes adding marketplaces has completed. Set the variable to a number of milliseconds to bound that stage:

```bash
export CLAUDE_CODE_SYNC_PLUGIN_INSTALL=1
export CLAUDE_CODE_SYNC_PLUGIN_INSTALL_TIMEOUT_MS=20000
```

The first line makes a `-p` run wait for plugin installation before the first query, and the second sets a 20-second limit on the marketplace stage. Once the limit is exceeded, Claude Code moves on to loading plugins from whichever marketplaces it has added so far.